**We automate all our setup and avoid clicking through consoles. Can tracing for Claude Models on Google Cloud be configured by API?**

On Claude Models on Google Cloud (Anthropic managed), yes. API tracing became available there on December 15, 2026. You add an OpenTelemetry destination, which is where your trace data is sent, either with the Admin API or in the Claude Console. Both routes call for the `roles/claude.admin` role, so make sure your automation has it. Once the destination exists, the API exports spans for your requests to it.

Check which offering you run, because that announcement named the Anthropic managed one, and Google Cloud also has a Google managed offering.